Two of Kwame's containers die seconds after launch. One prints `cannot create or write to base directory`. The other logs `[runner:fatal]` and says that the base directory check timed out. He is about to change file permissions on both.

These containers are runners in a Claude Code self-hosted environment (public beta, Team and Enterprise plans), which runs cloud sessions inside his network. The messages have different causes.

The first runner can't create or write to `--base-dir`, which defaults to `/workspace`. Kwame fixes the directory's ownership or points `--base-dir` at a writable path.

The timeout on the second runner means that the directory is on a hung NFS or CSI mount. He checks mount health there rather than permissions.

This startup check exists from v2.1.225. Earlier runners didn't check the base directory at startup.